A Python team runs an event-ticketing backend written with async code throughout. They want Claude to check venue websites and operate a desktop seating tool, and they're about to wrap a synchronous driver in worker threads so that it fits the rest of the service.

Anthropic's Python SDK already ships async versions of both toolset classes. `BetaAsyncAbstractBrowserToolset20260801` is the async class for the browser use tool, through which Claude navigates, reads and interacts with webpages. `BetaAsyncAbstractComputerToolset20260801` is the async class for the computer use tool, through which Claude sees desktop screenshots and works the mouse and keyboard. Both toolsets are in beta, and the team still supplies the driver that operates the browser or desktop. The Python browser and computer toolset guides in the `anthropic-sdk-python` repository cover the async classes.